**Exercises with answers: background compaction in the Python SDK**

These problems follow Anthropic's Python example of background compaction, a Claude API beta in which Claude summarizes earlier messages into a compaction block while the conversation proceeds.

**1. A reply reports 1,700 input tokens and 450 output tokens. `COMPACT_AT_TOKENS` is 2000. Does compaction start?**
The example sums `response.usage.input_tokens + response.usage.output_tokens`, giving 2,150, because the next request will resend the reply. That passes the threshold, but two more conditions apply: this must not be the final turn, and no compaction request may be pending. The figure of 2000 is intentionally small, and a real application picks a value near its input budget.

**2. The compaction request carried messages 1 to 5. Messages 6 to 8 were added before it returned successfully. List the history after the swap.**
It has four entries: the compaction block, then messages 6, 7 and 8.

**3. Where in the turn does `if pending is not None and pending.done():` belong, given that `pending` is the future for the compaction request?**
It belongs at the very top, ahead of appending the user message and sending the request. The swapped history then goes out on the first request after the block arrives, so thinking produced during the summary's creation stays valid. If you send thinking blocks back on a model with preserved thinking, that validity also depends on the conditions for kept thinking holding.

**4. Which parameter values distinguish the compaction request from a normal turn?**
Both use `claude-opus-5-6`, one shared `system` prompt and the `compact-2026-09-04` beta. The compaction request alone passes `compaction`, and its `max_tokens` is `16000`, compared with `8192` for conversation turns.